Irrigation valves in a commercial greenhouse are opened by a function on the grower's own server, and an agent may call it. The programmer wants to know who stops a valve from opening when a call is not permitted.

That function is a custom tool in Claude Managed Agents: the agent requests it, and the application executes it. Custom tools default to the `always_allow` permission policy, under which the call is passed to the application marked `allow`. The `always_ask` and `auto` policies can be set on custom tools as well.

Since execution happens on the grower's server, the application has to act on the permission outcome itself. When the agent emits an `agent.custom_tool_use` event, the handler reads its `evaluated_permission`. Only if the call is allowed does it open the valve and send back a `user.custom_tool_result` event. A handler that skips this check ignores whichever policy was set.